A tester's Claude account for sign-up from your connector (Signing in with Claude beta) has to be able to add connectors. Its email address must not belong to an existing account in your product, so that clicking **Continue with Claude** creates a new account. Run the test in a browser that isn't logged in to your product. If you can, choose a Free, Pro, Max or Ultra plan. On a Team or Enterprise plan, the test might be blocked or might add the connector for the whole organization.